Pull-based and push-based integration each bring one strength and one cost to Claude ticket routing:

- **Pull-based** (your code fetches the latest tickets on a schedule): easier to implement, but sensitive to pull frequency. Too high a frequency might cause unnecessary calls to the support ticket system, and too low a frequency might be overly slow.
- **Push-based** (the ticket system sends a webhook event to your routing service): more web-scalable, but you need to expose a public endpoint.